Message history in a comic-shop inventory assistant is append-only, and its developer would rather not rewrite stored turns. The app cuts off old messages, which leaves the thinking in the remaining turns failing the prefix check, the comparison that Claude Fable 5.1 makes between resent thinking and its original conversation.

The Claude API can discard those blocks itself:

```python
THINKING = {
    "type": "adaptive",
    "block_binding": {"prefix_mismatch_behavior": "drop_block"},
}
```

Setting this once after the cut isn't enough. It belongs on every request that includes those turns, together with the `thinking-binding-controls-2026-08-01` beta header. The same approach works after a summary the app wrote itself.

The result matches manual stripping: Claude reads the turns without that thinking, and output tokens can go up. On Claude Sonnet 5.5 and Claude Haiku 5.5, `block_binding` needs adaptive thinking, as shown.